**An agent stalled at its spending limit. Nulling the budget looks like the quickest fix, and I'll put a limit back tomorrow. Good idea for a Claude Managed Agents session?**

No, because tomorrow's step won't be accepted. In Claude Managed Agents (beta), passing `"budget": null` removes the budget one-way, and the session can't be given one again. Replace the cap instead: send a new `max_list_cost`, which resumes the paused work automatically and leaves the session budgeted. The amount is in cents, so "500" means $5, and it has to be strictly greater than the list cost the session has consumed. For a session that has consumed $5, a cap of "500" doesn't qualify, while "800" ($8) does.